**Changing the rollout strategy on a Helm tunnel install**

The rollout strategy is the setting to change when a Helm install of a Claude Enterprise MCP tunnel has to operate right at the tunnel's capacity limit, meaning its maximum number of tunnel clients. This applies only when running at the limit is unavoidable. The normal course is to stay below the tunnel maximum, for example by stopping an unneeded tunnel client or lowering `gateway.replicaCount`.